**`ActionsManager` execution logs**

`ActionsManager`, the TypeScript action runner in the email-agent demo of anthropics/claude-agent-sdk-demos (Actions Specification v2), appends one JSON line per executed action to a daily `YYYY-MM-DD.jsonl` file in `agent/custom_scripts/.logs/actions`. Each entry has `timestamp`, `instanceId`, `templateId`, `sessionId`, `params`, `result`, `duration` in milliseconds, and `error`. The action's full params end up on disk. If the write fails, the problem is only printed with `console.error`.

```typescript
const date = new Date().toISOString().split("T")[0];
const logFile = join(this.logsDir, `${date}.jsonl`);
await appendFile(logFile, JSON.stringify(entry) + "\n");
```